**Q: How do I uninstall a plugin from Cowork?**

Open the plugin under **Customize > Plugins** in Cowork and select **Remove**. That works for plugins you installed.

The exception is a plugin marked **This plugin is required by your organization**. Administrators on Team and Enterprise plans can require plugins for everyone, and those can't be removed.

If your organization deploys Claude Desktop with its own model provider, note that removing a plugin you uploaded also removes its earlier versions. And if you only want to turn a plugin off without removing it, open it and select **Disable plugin** instead.